**The Agent SDK**

The Agent SDK lets you build your own agents powered by Claude Code's tools and capabilities. It gives full control over orchestration, tool access, and permissions. Among the options around Claude Code, Anthropic's agentic coding tool, the Agent SDK is the best one for building custom agents for your own workflows, and it is meant for cases where the workflow is fully custom.